`UpdateWorkspace` (`POST /v1/organizations/workspaces/{id}`) and `CreateWorkspace` (`POST /v1/organizations/workspaces`) do more on Claude Platform on AWS than their names suggest: either one is what authorizes attaching a registered customer-managed encryption key (CMEK) to a workspace. The platform treats the attachment as a workspace operation, so encryption key actions such as `RegisterKey` or `UpdateKey` do not cover it. The principal making the attachment additionally needs three AWS KMS permissions on the key: `kms:DescribeKey`, `kms:Encrypt`, and `kms:Decrypt`.